Regulated financial institutions looking for examination-ready recordkeeping and eDiscovery over their Claude usage are the audience for Shield. Through the Claude Compliance API, four kinds of Claude Enterprise content (chats, files, projects, and artifacts) go into compliant long-term storage, where behavioral analytics and natural language processing (NLP)-based risk detection provide surveillance.